**Entra token endpoint request from an AKS pod (Python)**

The endpoint `https://login.microsoftonline.com/{AZURE_TENANT_ID}/oauth2/v2.0/token` issues the Microsoft Entra token that an Azure Kubernetes Service (AKS) pod later exchanges for Claude API access. It takes form data with five fields and returns JSON containing `access_token`. `<APP_ID>` is the client ID of the Claude API audience app registration, and the assertion is the Kubernetes-projected token file's contents.

```python
import os
from pathlib import Path

import requests


def fetch_entra_token_via_federation() -> str:
    federated_token = Path(os.environ["AZURE_FEDERATED_TOKEN_FILE"]).read_text()
    response = requests.post(
        f"https://login.microsoftonline.com/{os.environ['AZURE_TENANT_ID']}/oauth2/v2.0/token",
        data={
            "client_id": os.environ["AZURE_CLIENT_ID"],
            "grant_type": "client_credentials",
            "scope": "api://<APP_ID>/.default",
            "client_assertion_type": "urn:ietf:params:oauth:client-assertion-type:jwt-bearer",
            "client_assertion": federated_token,
        },
        timeout=5,
    )
    response.raise_for_status()
    return response.json()["access_token"]
```